A vending machine operator gathers restocking remarks from route drivers and, at the end of the shift, posts all of them to a planning agent in one call. Quiet days go through. On Mondays, with about 130 remarks, the call now comes back with a `400` error.

The server was upgraded to self-hosted Claude Managed Agents 0.20.0, which limited one request to 50 events. A batch of 130 is over the cap, while the quiet-day batches happen to stay under it. Such oversized requests worked in 0.18.0.

The client has to split the list into requests of at most 50 events each. For the Monday load, that means three requests carrying 50, 50 and 30 events. Make the client change before the maintenance window if you are still planning the upgrade.